**`cleanupPeriodDays` in macOS managed preferences profiles**

`cleanupPeriodDays` and `desktopSessionCleanupPeriodDays` need to be set outside `Settings` in a macOS managed preferences profile for Claude Code. Version 2.1.345 (December 10, 2026) went back to ignoring both keys when they were placed under `Settings`, which matched the behavior before 2.1.341. An admin whose profile nests them there should move them out.